Does a tool call get unlimited time once the agent no longer has to sit and wait for it? In Claude Managed Agents the answer is no: a call running alongside the agent's other work is still subject to its time limit. Only calls that run as MCP Tasks are excepted. This holds for sessions created with async tools, the beta feature that lets calls run while the agent continues.